**Recovering from an error midway through a test load**

*Kubernetes, self-hosted Claude Managed Agents. `pg_restore` errored while loading a backup into `_restored`. Next move? And what's the cleanup once it passes?*

Fix whatever caused the error, then start over with a fresh database. Drop the second database:

```sql
DROP DATABASE <database>_restored;
```

Repeat both earlier steps in order: create it again with `CREATE DATABASE <database>_restored OWNER <role>;` as a database administrator connected to the `postgres` database, then rerun the load. The backup passes once it loads with no error.

Cleanup uses the identical `DROP DATABASE <database>_restored;` statement, run by the database administrator when the test is finished. Your deployment keeps running throughout, and no server should be started on the second database.